# A conversation's path from `"error"` to `"drop_block"` and back

Preserved thinking, available on Claude models such as `claude-opus-5-6` and `claude-sonnet-5-6`, ties each thinking block to the content that came before it. The request field `thinking.block_binding.prefix_mismatch_behavior` controls what happens to a block that fails this prefix check. An application that handles failures in code treats the field as per-conversation state with three stages.

**Strict by default.** Every request sends `"error"` together with the beta header `anthropic-beta: thinking-binding-controls-2026-08-01`. A failed check then surfaces as a 400 regardless of the model.

**Recovery.** The application must first identify the error, and the structured fields can't do it: `invalid_request_error` is the type of any 400, and `error.details.error_code` is absent here. Matching the `message` text, normally discouraged, is the right approach for this error. Only one phrase is safe to depend on, because the surrounding words can change:

```python
def is_prefix_failure(message: str) -> bool:
    return "The block is bound to a different conversation" in message
```

On a match, that one conversation changes to `"drop_block"`, with `type` set to `"adaptive"`, while the others stay strict. The API doesn't remember the setting between requests, so the choice is stored with the conversation and sent on all its later requests. The application resends once and logs the error. A repeat of the same error shows that the setting didn't reach the API.

**Return.** Dropping can cost more and can affect quality and latency, and it doesn't have to be permanent. To end it, remove from the history the blocks that the API has been dropping, which the response's `input_transformations` array lists, and hold on to the thinking Claude produced since. Provided nothing else has changed, the conversation is accepted with `"error"` once more.